**Removing `fallbacks` from batch requests**

`fallbacks`, the beta Claude API field that asks for a refused request to be retried on another model, has to come out of a batch before the batch is accepted. Delete the field from every request that sets it, because even one remaining use gets the whole batch rejected with a 400 `invalid_request_error`. After that change, handling refusals is the application's job. Server-side fallback doesn't run for batches, so your own code must retry any batch request that comes back refused.